A backend engineer at a language-tutoring startup has been asked to build a bot for live Zoom lessons. Zoom offers many developer interfaces, and she can't tell which ones form the foundation and which are extras.

The `/build-zoom-bot` skill in the partner-built Zoom plugin for Claude (in Anthropic's `anthropics/knowledge-work-plugins` repository) sorts them into two tiers. Its second workflow step routes to Zoom's Meeting SDK and RTMS as the core implementation path for a meeting bot. Its third step adds two more pieces when needed: the REST API for meeting and resource management, and Webhooks for asynchronous events.

In practice she starts the design with Meeting SDK and RTMS. If the bot must also manage lesson meetings or related resources, the REST API joins the plan. If it must respond to asynchronous events, Webhooks are added. A bot that needs neither can leave them out.